**Finding the class for chat, transcription or phone data**

Chat, live transcription and phone details each map to named classes in the Zoom Video SDK for Windows. For dial-in info the class is `IZoomVideoSDKSessionDialInNumberInfo`, and for phone country info it is `IZoomVideoSDKPhoneSupportCountryInfo`. Transcription uses two: a language is an `ILiveTranscriptionLanguage` and a message is an `ILiveTranscriptionMessageInfo`. A chat message is an `IZoomVideoSDKChatMessage`. The Zoom plugin's Windows API reference, in Anthropic's knowledge-work-plugins repository, lists these five together as session and message classes.